**Design note: where purchasing authority sits in the Claude for commerce shopping agent**

The shopping agent in Claude for commerce, Anthropic's open-source commerce blueprint, helps a customer up to the point of purchase and then hands over. Three boundaries produce that behavior.

*The interface.* All access to your systems goes through one backend interface, which you implement over six services: catalog, cart, preferences, order, policy, and fulfillment. None of its methods places an order, and none moves money.

*The evidence.* Products, prices, availability, and store terms are stated only when tool results in the conversation supply them. The cart has a matching restriction: a write is accepted only for a product ID that a catalog tool or an order tool returned during that same session.

*The hand-off.* Checkout stages a summary, and the customer confirms it in your app. A store that uses a hosted checkout has its back end return the checkout URL. The host renders that URL, and it never passes through the model.

Inside these boundaries the agent does a lot of work. It searches the catalog, compares finalists, and converts a described need into a shortlist with a recommendation. Given a goal such as a trip, an event, or a room, it plans a coordinated set of items and fits them to a budget. It then fills the cart and passes the customer to your checkout.

These limits sit alongside the blueprint's wider design, which combines a single agent with skills, UI components as tools, harness-enforced safety, prompt caching, memory, and evals.